# Code review: credential script for Claude Code on Amazon Bedrock

A teammate submitted this Bash snippet for a production job that runs Claude Code through Amazon Bedrock. The description says that the access key belongs to an IAM user and that the API key is a long-term key.

```bash
export AWS_ACCESS_KEY_ID=your-access-key-id
export AWS_SECRET_ACCESS_KEY=your-secret-access-key
export AWS_SESSION_TOKEN=your-session-token
export AWS_BEARER_TOKEN_BEDROCK=your-bedrock-api-key
```

**Line 3: remove it for this key.** `AWS_SESSION_TOKEN` is required only with temporary credentials. An IAM user's access key needs just the first two exports.

**Line 4: this is a second authentication method.** An Amazon Bedrock API key is a bearer token that authenticates requests in place of AWS credentials. While `AWS_BEARER_TOKEN_BEDROCK` is set, Claude Code authenticates with that key. Please pick one method so the script's intent is clear.

**Line 4: reconsider the key type.** A long-term key stays valid until an expiration date you choose, and AWS recommends it only for exploration. For production environments AWS prefers short-term keys, which last up to 12 hours.

**Caching differs between the two options.** Access key environment variables are read through the AWS default credential provider chain, and Claude Code's in-memory credential cache covers them, along with `aws configure` profiles, SSO profiles and AWS Management Console credentials. The API key never uses that chain, so the cache does not apply to it.

Suggested revision, supplied with a short-term key:

```bash
export AWS_BEARER_TOKEN_BEDROCK=your-bedrock-api-key
```